The amount of content in a single span exported to an Anthropic OpenTelemetry destination can be capped in bytes. The cap may be as low as 1 and as high as the API's own maximum, and a request that goes over gets an error naming that maximum. With no cap of your own, either `null` or an omission at creation, the API's maximum is the only limit. The Anthropic Terraform provider calls this cap `max_content_bytes`, under `traces` in `anthropic_telemetry_destination`.